**The `fallback-credit-2026-07-01` beta header**

`fallback-credit-2026-07-01` is the beta header that enables fallback credit on Claude Platform. The feature applies when one model refuses a request and the developer retries it on another model. With fallback credit, that retry doesn't pay to cache the conversation a second time. The refusal can carry a credit token, and the retry presents the token to redeem the credit. Only the part that the first model read from its cache is credited. If the token field is missing from a refusal, send this beta on the first request.